**What `get(0)` assumes when looking up a repository mount**

Before a GitHub token can be updated on a Claude Managed Agents session (beta), the Java code has to say which mounted repository it means. It lists the session's resources, takes an entry from `.data()`, reads that entry as a GitHub repository and calls `.id()`. Taking entry zero fits the case where the repository comes first in the listing. The value obtained this way is the repository's resource ID.

```java
var listed = client.beta().sessions().resources().list(session.id());
var repoResourceId = listed.data().get(0).asGitHubRepository().id();
```